`MaxTokens`, a property of `MessageCreateParams`, has a side effect on timing in the Anthropic C# SDK. Non-streaming Claude API requests normally time out after 10 minutes, but a value under 20,000 brings a shorter default, which can be as low as 30 seconds. Code that needs a known limit for one particular call can set `Timeout` through `WithOptions`:

```csharp
using System;

var message = await client
    .WithOptions(options =>
        options with { Timeout = TimeSpan.FromSeconds(42) }
    )
    .Messages.Create(parameters);
```